**What's this "Advanced AI Safety Addendum" I was told to accept, and what comes after it?**

Consenting to it is the first step in turning on data sharing for Claude Opus 5.6 on Claude Models on Google Cloud (Google managed). You give that consent for your project in Model Garden. Data sharing gives Anthropic access to your prompts to the model and its responses.

The second step takes one of two paths:

- **Standard:** On the Claude Opus 5.6 model card, click **Enable**, answer the questions, and accept the terms.
- **Private offer:** Accept the offer in Cloud Marketplace, then enable the model's location with the `enableModel` API.

A `setPublisherModelConfig` request for each location you use completes the setup.